**Adding a data source in Claude in Chrome**

Claude in Chrome can extend an existing metrics summary with another data source, and the user does not need to start over. Claude looks in a new tab and adds what it finds to the summary. A sample follow-up is: "Can you also pull our revenue metrics from Stripe? I need MRR, new subscriptions this week, and churn rate. Add them to the summary." The extension is available to all paid plan users.